**`Anthropic\Bedrock\Client`**

`Anthropic\Bedrock\Client` is the Anthropic PHP SDK class for Amazon Bedrock's `bedrock-runtime`, and it is meant for the `InvokeModel` API. Two static methods create it, `::fromEnvironment()` and `::withCredentials()`. The first looks like this:

```php
$client = Anthropic\Bedrock\Client::fromEnvironment();
```

For Claude on Bedrock through `bedrock-mantle`, the SDK provides a sibling class, `Anthropic\Bedrock\MantleClient`, which is built with `new` and an `awsRegion` argument.